# How thinking works on Claude Opus 5.6

Claude Opus 5.6 (`claude-opus-5-6`) runs adaptive thinking on every Messages API request. A request has two valid ways to treat the `thinking` field (`Thinking` in the C# and Go SDKs): leave it out, or set its type to `"adaptive"`. The two choices are equivalent in one respect that matters: adaptive thinking is on after either of them.

Since thinking has no off switch on this model, the control a developer has is the effort level, which determines how much the model thinks. It is set through `output_config.effort` and takes five values: `low`, `medium`, `high`, `xhigh` and `max`. A request that names no level gets `medium`.

Always-on thinking also affects response handling. The `content` of a Claude Opus 5.6 response is a list of blocks, and `thinking` blocks can come ahead of the text. Code should therefore select blocks by type instead of assuming that the first one holds the answer. This Python example does so:

```python
client = anthropic.Anthropic()

response = client.messages.create(
    model="claude-opus-5-6",
    max_tokens=4096,
    messages=[
        {
            "role": "user",
            "content": "Analyze the trade-offs between microservices and monolithic architectures",
        }
    ],
    output_config={"effort": "medium"},
)

for block in response.content:
    if block.type == "text":
        print(block.text)
```

Multi-turn conversations carry one more rule. When a later request sends thinking blocks back to Claude Opus 5.6, the earlier turns have to remain unchanged. An application that edits its history and then returns the thinking blocks can receive a 400 error.